After editing a handful of Python examples, a freelance data analyst wants to tidy her code, catch mistakes and run the tests without memorizing long commands. In the Claude Cookbooks repository (anthropics/claude-cookbooks), five `make` targets cover this work:

```bash
make format        # Format code with ruff
make lint          # Run linting
make check         # Run format-check + lint
make fix           # Auto-fix issues + format
make test          # Run pytest
```

`make check` combines a format check with linting, while `make fix` auto-fixes issues and then formats. `make test` runs pytest.

If she prefers to call the tools directly through uv, the repository's CLAUDE.md lists these commands as well:

```bash
uv run ruff format .           # Format
uv run ruff check .            # Lint
uv run ruff check --fix .      # Auto-fix
uv run pre-commit run --all-files
```

The last line runs the pre-commit hooks over all files.